Hidden items in a Mac's home folder, `~/.aws` and `~/.vimrc` among them, could no longer be edited or saved by one Cowork feature as of Claude Desktop v2.26454.0 (2026-10-06). Two days later, v2.31226.0 (2026-10-08) ended its saving into hidden folders, its typing into unresponsive apps, and its reports of typed text when none had been entered. The feature changed in both releases was computer use on macOS.